An organization-level credential, such as an `org:admin` login, lets Anthropic's beta Terraform provider manage organization resources on the Claude API, but a provider block using it can't set `workspace_id`. One exception exists from provider 0.2.0: an API key that isn't scoped to a workspace acts in the workspace that `workspace_id` names. An Admin API key does not qualify for that exception. A block for an admin profile looks like this:

```hcl
provider "anthropic" {
  organization_id = var.organization_id
  profile         = "admin"
}
```